Kwame has a working service that returns parcel locations, and he has a chatbot built on Claude. When customers ask where a package is, the chatbot never asks for tracking data. His code forwards the customer's question and nothing else.

What is missing belongs to the first step of tool use, the feature that lets Claude request information from outside its training data. In this step, called the initial request, the application sends Claude the question along with instructions on how to get extra data from external sources. Kwame therefore needs to send two things together: the customer's question and details on how tracking data can be retrieved. From there Claude can ask for the specific parcel's data, his server can fetch it from the tracking service, and Claude can answer after his application returns the result.